**Which commands does the pitch-deck skill run to turn a deck into slide images?**

The pitch-deck skill in Anthropic's anthropics/financial-services repository uses two commands in sequence during Phase 4, its validate-and-fix loop:

```bash
soffice --headless --convert-to pdf presentation.pptx
pdftoppm -jpeg -r 150 presentation.pdf slide
```

The first command converts `presentation.pptx` to a PDF, and the second turns `presentation.pdf` into JPEG slide images. Claude then checks each image against the skill's validation checklist. The skill warns that LibreOffice, the tool it validates with, does not render PowerPoint files accurately, so the file should still be reviewed in Microsoft PowerPoint before distribution.